Prepare, submit, wait, read: a Python program that uses the Claude Message Batches API follows that order. Preparation yields a list of `Request` objects, and submission is `client.messages.batches.create(requests=requests)`. Waiting is a polling loop that sleeps between checks and exits on the status `"ended"`, with each check made by `client.messages.batches.retrieve(batch.id)`. Reading comes last, by looping over `client.messages.batches.results(batch.id)`.

```python
batch = client.messages.batches.create(requests=requests)

while client.messages.batches.retrieve(batch.id).processing_status != "ended":
    time.sleep(10)

for result in client.messages.batches.results(batch.id):
    if result.result.type == "succeeded":
        print(result.custom_id)
```